**Five mistaken beliefs about searching Claude tiers and effort for savings**

An eval-driven cost search walks a staircase through a grid of Claude model tiers (rows) and effort levels (columns), entering at the top tier's low-effort cell and looking for the cheapest cell that clears a quality floor.

**"A stronger tier at low effort wins on every workload."** Input-heavy, single-shot tasks whose quality is flat across effort form an exception class, because per-token price dominates their cost. The walk enters at the usual cell, but it should descend the tiers quickly, and repeats belong in the bottom rows.

**"The round-0 diagnostic picks the starting cell."** That diagnostic, which profiles the workload before grid spending begins, allocates repeat runs and nothing more. Entry is unaffected by it.

**"One cost estimate is enough to rule out a tier."** Projection errors have been measured at about 2× on the optimistic side and 2.8× on the pessimistic side. A bare point estimate therefore cannot prove that a tier is too expensive.

**"Every step of the walk has a cost ceiling."** The entry probe is bounded, being the cheapest cell of the top tier. Moving right along the top row before the first pass is different: no incumbent (a passing cell whose cost caps later probes) exists yet, so that stretch is cost-unbounded by construction. This exposure is what the regime probe costs.

**"If the top row fails, keep looking for savings."** A top row that fails the floor throughout shows that the eval sits at or above the models' capability frontier. The upgrade is then about quality and not cost. End the search for savings and report that finding.